A Ruby script drafts the weekly order for a florist, with Claude checking wholesale stem prices. If a price check breaks, the owner wants the run halted immediately.

The Ruby SDK's tool runner (beta) has no hook that returns tool results, so step it with `runner.next_message`. When that call returns, this turn's tools have run and their results sit in `runner.params[:messages]` as the last, user-role message, not yet sent to Claude.

```ruby
loop do
  message = runner.next_message
  break unless message

  results = runner.params[:messages].last
  if results && results[:role] == :user && results[:content].is_a?(Array)
    results[:content].each do |block|
      if block[:type] == :tool_result && block[:is_error]
        raise "Tool failed: #{block[:content]}"
      end
    end
  end

  break if message.stop_reason != :tool_use
end
```

Raising stops the loop, which suits the florist. The alternative is to log the error and continue, letting Claude handle it. The loop otherwise ends when no message comes back or the stop reason is not `:tool_use`.